Long data-cleaning jobs in Luis's agent service occasionally stop partway, and he cannot tell whether the job was cut off by an infrastructure restart or ended for another cause. He wants to relaunch only the restarted ones.

The TypeScript Claude Agent SDK marks this case. Version 0.3.273 added `reason: "worker_restart"` to `task_notification` messages when a background task was stopped by a worker process restart. Luis checks for that value and relaunches the matching jobs.

The same version explains a new line he noticed in a transcript. It added a one-line transcript notice when the SDK host's `Stop` or `SessionStart` hook callback times out. The notice is shown once until the host answers again, so a single notice can stand for several timeouts in a row.